**I wrote eight good examples for my Claude support bot. That's plenty for a quick eval, right?**

Eight is too few to rely on. Below fifteen inputs, a single flaky case swings the score. With eight cases graded pass or fail, each one is worth 12.5 points of the pass rate, so one case that flips between runs can look like a real gain or regression from your prompt rewrite or model migration. Keep your eight as a seed and build up to at least fifteen, since fifteen to a hundred is the recommended range for a first eval of a Claude-powered application. Hand-written examples also tend to reflect what is salient to you more than what is frequent, so production logs, bug reports and support tickets are good places to find the rest.